**Who wrote this transcript message?**

An `assistant` role alone does not establish authorship in a Compliance API local session transcript (Claude Enterprise). Clients supply earlier assistant turns as history, and a turn with no matching captured response remains unverified. That message gets a `provenance.type` of `client_asserted`. Other records were written by neither the user nor a model, because the messages endpoint inserted them. The stand-in for the system prompt, which is never returned, is one example, and records of this kind are typed `synthetic_marker`.